**Q: Raw audio and video capture from the Zoom SDK: equally supported on every platform, right?**

No. Raw recording, meaning the capture of unprocessed audio and video frames from the Zoom SDK, has three levels of support in the Raw Recording guide of the Zoom plugin, a partner-built plugin in Anthropic's knowledge-work-plugins repository. The desktop platforms, Linux, Windows and macOS, are rated "Primary." The mobile platforms, iOS and Android, are rated only "Light." For all five of those platforms the guide lists the Zoom Meeting SDK and the Zoom Video SDK. Web is the exception, with no native support at all, so a browser app has no SDK route to the raw frames.